Speech therapists use an app that turns children's session notes into progress reports through the Claude API. Its developer wants to move it to Claude Opus 5.6 and intends to flip a workspace's storage setting over lunch.

Session notes about named patients are protected health information (PHI), which changes the path. Claude Opus 5.6 is a Covered Model, requiring 30-day retention unless the organization qualifies to use it with zero data retention. If the Business Associate Agreement covers PHI only under zero data retention, PHI must not pass through a workspace with 30-day retention.

To use PHI with a model that requires 30-day retention, the developer should contact Anthropic support or the account team about a separate HIPAA-ready organization. HIPAA readiness is enforced at the organization level. No PHI should be sent until they confirm that the organization is ready.